**Which client method, which version, which machine: placing a tool in the Anthropic Go SDK**

Before adding an Anthropic-defined tool (one that Anthropic specifies and a request merely enables) to Go code, settle three things.

**The method that carries the request.** The advisor tool belongs to the beta namespace. Its param is `BetaAdvisorTool20260301Param`, and the call is `client.Beta.Messages.New`. Code execution through `CodeExecutionTool20260521Param` is non-beta and goes through `client.Messages.New`.

**The version of the struct.** Param names end in a date followed by `Param`, and one tool can exist under several dates. Code execution is an example: the SDK has both `CodeExecutionTool20260120Param` and `CodeExecutionTool20260521Param`. The result type to expect from the `20260521` version is `BashCodeExecutionToolResultBlock`. Further versioned params include:

- `WebFetchTool20260318Param` for web fetch; setting `UseCache: anthropic.Bool(false)` skips the cache
- `MemoryTool20250818Param` for memory
- `ToolSearchToolRegex20251119Param` and `ToolSearchToolBm25_20251119Param` for tool search, both of which need `Type` set explicitly

```go
freshFetch := anthropic.WebFetchTool20260318Param{
    UseCache: anthropic.Bool(false),
}
```

**The place where the tool runs.** Web search and code execution are executed on the server. Bash (`ToolBash20250124Param`) and text editor (`ToolTextEditor20250728Param`) are executed by the client: Claude emits a `tool_use` block, and the Go application handles it locally.

Take a team that wants Claude to run some analysis code without building a local executor. Code execution fits, because the server does the running, and `CodeExecutionTool20260521Param` needs no beta call. If the same team wants commands run on its own machine, it chooses bash and writes the local handler itself.